"Schedule your free demo today" and "File sync complete" keep triggering alerts from the keyword rule that Dana, a school administrator, set up to catch appointment requests. Keywords alone cannot tell an invitation from an advertisement. The Meeting Request Extractor in the Claude Agent SDK email agent demo, a TypeScript listener that runs on each received email, uses a second gate. It first matches "meeting", "schedule", "call" or "sync" in the subject, then asks Claude through `context.callAgent` for structured details that include the required boolean `isMeetingRequest`. The result is stored in `details`, and the next statement is:

```typescript
if (!details.isMeetingRequest) return;
```

The calls to `context.notify`, `context.addLabel` and `context.starEmail` all come after this line. An email that matched a subject word but is not a real meeting request therefore produces no notification, no label and no star, although it did go through the model call.